**`MessageBatchErroredResult` and its `ErrorResponse`**

`MessageBatchErroredResult` reports a failed request in a Claude API Message Batch. Its `type` is `"errored"`, and its `error` field is an `ErrorResponse`. That `ErrorResponse` has `type: "error"`, a nested `error` (an `ErrorObject` with `type` and `message`), and a `request_id` that is a string or null:

```json
{
  "type": "errored",
  "error": {
    "type": "error",
    "error": {"type": "api_error", "message": "Internal server error"},
    "request_id": null
  }
}
```